# Worked example: finding the top sales region with one script

A developer wants Claude to name the highest-revenue region out of five, and each region needs its own SQL query. Programmatic tool calling on the Claude API handles this by letting Claude call the query tool from code in a code execution container. It requires tool version `code_execution_20260120` or later and a supported model such as `claude-opus-5-6`.

**Tools.** The request lists the code execution tool plus a custom tool. The `allowed_callers` field guides Claude to call that tool from code, and the description states the output format.

```json
[
  {"type": "code_execution_20260120", "name": "code_execution"},
  {
    "name": "query_database",
    "description": "Execute a SQL query against the sales database. Returns a list of rows as JSON objects.",
    "input_schema": {
      "type": "object",
      "properties": {"sql": {"type": "string", "description": "SQL query to execute"}},
      "required": ["sql"]
    },
    "allowed_callers": ["code_execution_20260120"]
  }
]
```

**Script.** Claude can write Python that awaits the tool with a dict of arguments and parses each JSON reply:

```python
regions = ["West", "East", "Central", "North", "South"]
results = {}
for region in regions:
    rows = json.loads(await query_database({"sql": f"<sql for {region}>"}))
    results[region] = sum(row["revenue"] for row in rows)

top_region = max(results.items(), key=lambda item: item[1])
print(f"Top region: {top_region[0]} with ${top_region[1]:,} in revenue")
```

**Execution.** A tool call pauses the script until the application returns its result. The script then resumes where it left off, and the next response brings either more programmatic `tool_use` blocks or the completed run.

**Savings.** Calling the tool once per region through the model would take N model round trips, five here; the loop takes 1. The rows are summed in code before anything returns to Claude, so tokens go to a single printed line and not to the raw data.